Claude Design gives its best results with a few habits. Import a complete design system that includes styles, fonts, and components. Begin with core layout and content, then add interactions, edge cases, and polish. Mention early whether the design has to work on mobile, tablet, and desktop, or just one of those. Keep feedback specific: "Tighten the spacing between form fields to 8px" gives Claude what it needs, while "This doesn't look right" is hard to act on. Name components from your design system, as in "Use the Primary Button component."